Two colleagues at a game studio have the same symptom: the main Claude Code session ended, but its helper sessions are still running in tmux. Anneke can see hers on screen. Kofi cannot find his anywhere.

Both were using Claude Code agent teams (experimental, enabled with `CLAUDE_CODE_EXPERIMENTAL_AGENT_TEAMS=1`), where a lead session coordinates other instances called teammates. How to stop teammates left in tmux after the lead's session ends depends on where the lead was started.

Anneke started the lead **inside tmux**, so she closes the teammate panes in her own tmux window.

Kofi started the lead **outside tmux**. His panes are in a session named `claude-swarm` on a separate tmux server, reached with tmux's `-L` flag. After confirming with `ps -p <lead-pid>` that the lead's process has exited, he ends the session:

```bash
tmux -L claude-swarm-<lead-pid> kill-session -t claude-swarm
```